**Q: I synced our components with `/design-sync`, opened the artifact on claude.ai to fix a button style, and nothing is editable. Is this a permissions bug?**

It's working as intended. After Claude Code's `/design-sync` command publishes a React design system's components to claude.ai as a Design System artifact, the artifact's page is read-only. Changes to the design system are made in the repository. Edit the button's code there, then run the command again at the Claude Code prompt in that repository:

```text
/design-sync
```

To keep later syncs going to the same artifact, commit `.design-sync/artifact.json`, the file where Claude records the artifact's link.